An intervention specialist, Gloria, sorts students' wrong answers into two piles: those who need last year's material and those who need more work on this year's. A bare list of related standard numbers has never told her which pile is right.

The k12-check-for-understanding skill (anthropics/k12-teacher-skills) requires two Learning Commons Knowledge Graph calls when the connector is available:

```
find_standards_progression_from_standard(caseIdentifierUUID, direction="backward")
find_standards_progression_from_standard(caseIdentifierUUID, direction="forward")
```

Both directions are required, and `caseIdentifierUUID` is the identifier of the resolved standard. The results carry the coherence map. In the skill, that map, not the list of codes, grounds every prior-grade versus on-grade route, which is the same sorting Gloria does when deciding where a response should send a student.